# Decision guide: which item, and which format?

Trainers using the AI Fluency for pK-12 Train the Trainer kit from Claude Academy face two quick choices when they gather materials for a workshop.

## Choice 1: Who is the item for?

| The person who needs it | What to reach for |
|---|---|
| You, the trainer | The deck and the facilitator guide |
| The people you train | The learner workbook |

Those three items make up the whole kit. Only the learner workbook is designed to be passed along to participants, and the other two are for your own use.

## Choice 2: How will learners receive the workbook?

Buttons at the bottom of the workbook on its Claude Academy page let you download it in either of two formats.

| Your plan | Format to download | Why it fits |
|---|---|---|
| Email the workbook to participants | HTML file | It is a fillable copy that can be emailed. |
| Post the workbook for participants | HTML file | The same fillable copy can be posted. |
| Hand out paper copies | PDF | It is the printable version. |

The short rule is that HTML is for filling in and PDF is for printing. A trainer who wants colleagues to complete a digital copy should choose the HTML download, while one who plans to use a printer should choose the PDF.